Upgrade week has arrived for a real-estate site that shortens listing descriptions into captions. Its Messages API requests run on Claude Sonnet 5.5 with `thinking={"type": "between_tools"}`, which stops Claude from reasoning before it answers. The developer wants to change the model to Claude Sonnet 5.6 and keep everything else as it is.

The setting can't come along. Claude Sonnet 5.6 always thinks, so its thinking can't be turned off, and code that turns off thinking fails on a model that always thinks.

The route to Claude Sonnet 5.6 from a setup with thinking off is to start at `low` effort. The developer removes the thinking-off value, sets effort to `low`, and retests the captions. Low effort has a second benefit for this site: it works both on models that always think and on models that allow thinking to be turned off.